**Q: How do I know when my external transcript store has lost data?**

Watch the message stream for `mirror_error`. When the Claude Agent SDK cannot write a batch of transcript entries to your `SessionStore` adapter, it drops the batch and emits `{ type: "system", subtype: "mirror_error" }` into the iterator. The query continues normally, so monitoring for that message is how you detect the gap.

The consequences depend on how the run started. A fresh session keeps a local transcript that outlives the run. A run resumed from the store writes its local copy into a temporary config directory that the SDK deletes at the end, so once that run finishes, a dropped batch has no surviving copy anywhere.